A web developer tries to open a coding session on a side project saved on his desktop, and the app refuses. Inside an approved repository, Claude also declines to edit a file one directory up.

Both refusals come from **Allowed workspace folders**, a Config page setting in Claude for Government. Once it is configured, Claude Desktop starts a Code session only in a folder the setting permits, on Windows, macOS, and Linux alike. Claude's file reading and editing tools then reject files outside the permitted folders. Two exceptions exist: files Claude Code keeps for the session, and reads of plugin files. He can move the work into a permitted folder or ask an administrator to add the folder. This limit covers the file tools; on Windows, the setting does not confine what shell commands can read or change.